`wslInheritsWindowsSettings` is a Claude Code policy key that shipped in version 2.1.118 (April 23, 2026). It allowed WSL on Windows to inherit the managed settings defined on the Windows side. The key concerns Claude Code running in WSL on a Windows machine, and the settings it passes along are the Windows-side managed ones.